**A "can be lost soon" warning in a Claude Code cloud session**

Seeing `Files in this session can be lost soon` in a Claude Code cloud session means the files held there are at risk. The related warning `Work in this session that isn’t pushed can be lost soon` says the same about changes that have not been pushed. Both notices come from one cause, the expiry of the cloud session's environment, which can take unpushed work and session files with it.